Claude Opus 5.6 is documented in detail in a system card, Anthropic's term for an in-depth document about a model, and it shares that card with Claude Sonnet 5.6. The full title is Claude Opus 5.6 and Sonnet 5.6 System Card. Its URL includes both model names after a `/document/` segment: https://www.anthropic.com/document/claude-opus-5-6-sonnet-5-6-system-card.